**System-role content partway through a session**

A Managed Agents session (Claude API, beta) can gain system-role content after the conversation is already under way. Such content is added to the end of the session as its own turn, marked `role: "system"`. A client reading the session's event stream meets this mid-conversation message as the system message event, which has the schema name `BetaManagedAgentsSystemMessageEvent`.